**Getting agent status messages into a Slack channel**

A developer who wants an agent's notifications to appear in Slack first creates an incoming webhook URL by adding an app to the Slack workspace and enabling incoming webhooks. The TypeScript code then sends each notification's `message` to that URL as a JSON `text` value beginning with `Agent status:`. In the Claude Agent SDK, the piece that runs this code is a hook callback (type `HookCallback`) registered, without any matcher, for the `Notification` event, and its input is cast to `NotificationHookInput`.

```typescript
import { HookCallback, NotificationHookInput } from "@anthropic-ai/claude-agent-sdk";

const notificationHandler: HookCallback = async (input, toolUseID, { signal }) => {
  const notification = input as NotificationHookInput;
  try {
    await fetch("https://hooks.slack.com/services/YOUR/WEBHOOK/URL", {
      method: "POST",
      headers: { "Content-Type": "application/json" },
      body: JSON.stringify({ text: `Agent status: ${notification.message}` }),
      signal
    });
  } catch (error) {
    console.error("Failed to send notification:", error);
  }
  return {};
};

const options = {
  hooks: { Notification: [{ hooks: [notificationHandler] }] }
};
```